A video production company's IT manager finds a log entry showing that Claude ran a shell command during an editor's Cowork task. The editor doesn't remember approving anything, and the manager has been scrolling through nearby timestamps to guess what happened.

Cowork's OpenTelemetry monitoring, available on Team and Enterprise plans, offers an exact link. The entry he found is a `tool_result` event, logged when a tool completes execution. It carries `tool_use_id`, a unique identifier for that tool call. Cowork also exports a tool decision event for tool permission decisions.

To see how the call was approved, he copies the `tool_use_id` from the `tool_result` event and finds the tool decision event with the same value. Monitoring of sessions on the editor's computer requires Claude desktop app version 1.1.4173 or later.